Landing on personal usage settings while trying to set a spending cap for Claude Tag has three possible causes. The admin's role can't view billing, the plan is a single-seat Team plan, or the organization is a trial that hasn't enabled usage billing. A redirect to personal settings happens when the organization has a hybrid desktop deployment. In each case the page that couldn't be reached is the Claude Tag usage page at `claude.ai/admin-settings/usage/claude-tag`.